Rosa leads a small team that builds a support assistant for a furniture retailer. Whenever a newer language model comes out, her manager asks whether they should switch, and she has no steady way to answer beyond reading announcements and guessing.

One Code with Claude session addresses this question. It is called "Picking the right model" and is listed on claude.com at claude.com/code-with-claude/session/sf-picking-the-right-model. Its listing describes it as "Hands-on techniques for testing and comparing models against your use case, so you can make a confident call each time a new release ships."

For Rosa, the use case is her retailer's support assistant, so the techniques concern testing models against that work and comparing them. The listing's stated aim is a confident decision with each new release, which is the recurring choice her manager keeps raising. She can find the session at that address.